Priya, a product manager at a meal-kit startup, has to choose a direction for a new signup page. She has no sketch to begin from, wants to weigh several options against each other, and will do part of the review on her phone during the commute.

The Subframe plugin for Claude supports that sequence. Its marketplace listing says a user starts with inspiration drawn from real apps and landing pages, which gives Priya a starting point. The next step is comparing variations side by side on the design canvas, the workspace that Subframe shows in the chat. When she wants a closer look, any design opens fullscreen for review and visual editing. That fullscreen view works on desktop and on phones, so she can inspect and adjust an option on either device.